**Self-test: Claude API citations**

Try each exercise before reading its answer. All of them concern the citations feature on active Claude models such as `claude-haiku-5-5`.

**Exercise 1.** A museum guide app answers visitor questions from exhibit texts and must show where each statement came from. Which feature fits, and why?

*Answer:* Citations fits. It grounds Claude's responses in the documents that the app provides and returns the exact passages supporting each claim. The team can verify answers, and visitors can see the sources.

**Exercise 2.** The app uses retrieval-augmented generation (RAG), fetching text chunks before each request. How should a chunk be sent so that Claude can cite individual sentences within it? How should it be sent so that it stays whole?

*Answer:* For sentence-level citing, each RAG chunk goes into a plain text document. To avoid further chunking, or to customize any additional chunking, the chunks go into one or more custom content documents, whose content blocks the developer defines.

**Exercise 3.** Match each location format to its document type: character index range, page number range, content block index range.

*Answer:* Character index ranges belong to plain text and are 0-indexed. Page number ranges belong to PDFs and are 1-indexed. Content block index ranges belong to custom content, are 0-indexed, and correspond to the original content list provided.

**Exercise 4.** True or false: citations are eligible for zero data retention (ZDR) without any conditions.

*Answer:* False. The feature is ZDR eligible, but restrictions apply to Covered Models.